`find-pod-keywords` is the keyword research skill in the Print on Demand Listings for Etsy plugin for Claude. Given a print on demand (POD) design or theme, it finds Etsy keywords and tags, along with estimated searches and competition. It is meant for a seller who is planning a new T-shirt, mug or poster design, or who is looking for a POD niche.